**`instructions` in `BetaCompactionConfig`**

`instructions` is the optional setting of `BetaCompactionConfig`, the Claude beta Messages API object that compacts a whole conversation into a signed `compaction` block. When `instructions` are given, they replace the server's own summarization prompt for that request. Otherwise the server's prompt is used. A value that is empty or made only of whitespace counts as absent.